**MCP results are just a string, right? I typed that field as `str` in my parser.**

Change the type, because the field is an array. The MCP connector (beta) in the Claude Messages API reports a tool's output in an `mcp_tool_result` block. Its `tool_use_id` equals the `id` of the `mcp_tool_use` block that made the call, `is_error` flags a failed call, and `content` is a list of blocks.

```json
{
  "type": "mcp_tool_result",
  "tool_use_id": "mcptoolu_014Q35RayjACSWkSj4X2yov1",
  "is_error": false,
  "content": [
    {
      "type": "text",
      "text": "Hello"
    }
  ]
}
```

That list holds `text` blocks. When you get images from MCP tools, which takes the `mcp-client-2026-11-21` beta header, it can hold `image` blocks too, so your parser should handle both types.